**The `metadata` builder method on `VaultCreateParams` (Java)**

`.metadata(...)` attaches key-value data to a Claude Managed Agents vault, the beta object that holds MCP server credentials. It accepts a `VaultCreateParams.Metadata` object. An entry is added with `putAdditionalProperty`, whose first argument is the key and whose second is a `JsonValue`. The `JsonValue` class lives in `com.anthropic.core` in the Anthropic Java SDK.

```java
import com.anthropic.core.JsonValue;

var vault = client.beta().vaults().create(VaultCreateParams.builder()
    .displayName("Alice")
    .metadata(VaultCreateParams.Metadata.builder()
        .putAdditionalProperty("external_user_id", JsonValue.from("usr_abc123"))
        .build())
    .build());
```